# Code review: a concatenated system prompt in a TypeScript support agent

**Submitted change** (Claude Agent SDK for TypeScript, running on Amazon Bedrock; `instructions` is a fixed file and `ticketContext` describes one ticket):

```typescript
options: {
  systemPrompt: instructions + "\n\n" + ticketContext
}
```

**Comment 1: this defeats the prompt cache.** `instructions` is identical on every request, while `ticketContext` is different each time. Joined into one string, they form a new system prompt for every ticket, so the unchanging instructions miss the cache along with the ticket details. A prompt that mixes fixed instructions with per-request context is the case that `SYSTEM_PROMPT_DYNAMIC_BOUNDARY` exists for.

**Suggested replacement:**

```typescript
import { query, SYSTEM_PROMPT_DYNAMIC_BOUNDARY } from "@anthropic-ai/claude-agent-sdk";

// in the query() call
options: {
  systemPrompt: [instructions, SYSTEM_PROMPT_DYNAMIC_BOUNDARY, ticketContext]
}
```

**Comment 2: no manual separators are needed.** If you later add more strings on either side of the marker, the SDK puts a blank line between neighbors on that side. It also deletes the marker, so nothing of it reaches Claude.

**Comment 3: confirm the SDK version.** Because this service is on Bedrock, it is outside the Claude API and Claude Platform on AWS, where splitting requires Claude Code v2.1.334 or later. That requirement would equally hold behind an LLM gateway, or with pre-release capabilities switched off, as `CLAUDE_CODE_DISABLE_EXPERIMENTAL_BETAS=1` does. TypeScript Agent SDK releases from v0.3.334 bundle a qualifying Claude Code.

**Comment 4: log the cache fields.** Every result message reports `cache_creation_input_tokens` and `cache_read_input_tokens`. Please record both so that cache token use can be tracked after the change.

**Comment 5: this does not port to Python.** The Python Agent SDK doesn't offer the array form.